Tomás is a freelance translator who forgets theory unless he can test it soon after reading. His habit so far has been to read an article about AI and then invent his own experiments, which wander off topic. He would prefer material in which each idea already comes with a matching lesson for trying it.

On Claude Academy, the course "AI Capabilities and Limitations" is organized in that way. Its four core topic sections are Next Token Prediction, Knowledge, Working Memory and Steerability. Each one holds two lessons: a lesson named after the topic and a "Try It Out" lesson.

Tomás can take them as four pairs, in outline order. He starts with "Next Token Prediction" and "Try It Out: Next Token Prediction", continues with "Knowledge" and "Try It Out: Knowledge", then "Working Memory" and "Try It Out: Working Memory", and finishes with "Steerability" and "Try It Out: Steerability".